Seven steps carry the coding agent of the AWS re:Invent 2025 demo from first noticing a bug to confirming the fix. It begins by stopping to analyze with the Think tool, then looks for the root cause and debugs by problem type. The fourth and fifth steps cover a console.log strategy and common issues with their solutions. The sixth is the 15-Minute Rule and the seventh is verification after fixes. Together they form the Systematic Debugging Framework in `prompts/DEBUGGING_GUIDE.md` of anthropics/riv2025-long-horizon-coding-agent-demo, an archived repository.